Getting experimental data out of a Benchling workspace and into a Claude conversation takes a short setup with two parts. The first is going to Customize → Connectors in Claude, and the second is signing in with the Benchling account that belongs to the user. What this sets up is the Benchling connector, the link through which Claude fetches data straight from the workspace.